**Case study: a summarizer that outgrew its one-statement policy**

A document summarizer on Claude Platform on AWS sent synchronous requests to one production workspace and authenticated with AWS SigV4 request signing. Its IAM role carried the minimal policy for that job:

```json
{
  "Version": "2012-10-17",
  "Statement": [
    {
      "Effect": "Allow",
      "Action": [
        "aws-external-anthropic:CreateInference",
        "aws-external-anthropic:CountTokens",
        "aws-external-anthropic:GetModel",
        "aws-external-anthropic:ListModels",
        "aws-external-anthropic:GetWorkspace"
      ],
      "Resource": "arn:aws:aws-external-anthropic:us-west-2:123456789012:workspace/wrkspc_01AbCdEf23GhIj"
    }
  ]
}
```

Two later changes each needed a permission that the workspace ARN could not carry.

**Change one: an API key replaced SigV4.** API key authentication requires `CallWithBearerToken`. An engineer appended it to the existing action list, which had no effect, because the action is route-less and does not bind to a workspace ARN. Widening the list to `aws-external-anthropic:*` would not have helped for the same reason. `AssumeConsole`, which opens the Claude Console, shares this property.

**Change two: a startup check that listed workspaces.** `ListWorkspaces` is account-scoped, like `CreateWorkspace`. A statement whose `Resource` is a workspace ARN silently drops such actions, whether they are named or matched by a wildcard.

The team kept the original statement and appended two more to the `Statement` array:

```json
{
  "Effect": "Allow",
  "Action": "aws-external-anthropic:CallWithBearerToken",
  "Resource": "*"
},
{
  "Effect": "Allow",
  "Action": "aws-external-anthropic:ListWorkspaces",
  "Resource": "*"
}
```

Inference stayed confined to `wrkspc_01AbCdEf23GhIj`. A SigV4 caller that never lists workspaces needs only the first policy.